In Tribe AI's Brand Voice plugin for Claude Cowork, the brand-voice-enforcement skill names "rigid enforcement over natural flow" as one of its common enforcement mistakes. Enforcement here means checking a piece of content against a company's brand guidelines. The skill holds that those guidelines are principles, not a checklist, and it says the resulting content should feel natural rather than mechanically assembled.